**Covering all snapshots and providers with one pricing row**

To price a model the same way across its dated snapshots and its provider-specific IDs, an administrator doesn't have to write a row for each. One row reaches them all, provided its key is an ID that Claude Code uses for a built-in model: either the model's own, like `claude-sonnet-4-6`, or the Bedrock, Agent Platform, or Foundry form. A separate row with an exact-match key still wins for its ID. These rows belong in `overrides`, inside the managed-only `modelPricing` key of Claude Code v2.1.242 and later.